**The `repo/` prefix in Claude Approvals**

`repo/` is the prefix that marks a custom classifier in the rules of a Claude Approvals policy file, `.claude/approvals.yml`. What follows the prefix is the name of the classifier's folder, since a custom classifier takes its name from that folder. So `repo/change_risk` refers to the classifier whose definition is saved at `.claude/classifiers/change_risk/def.yml`. A classifier answers a question about a pull request for an approval rule to use. Claude Approvals is in public beta on Team and Enterprise plans.